**Q: Our connector asks users to pick a region in Claude before connecting. Could that be why Continue with Claude never shows up?**

Yes. Claude displays no **Continue with Claude** dialog box (the connector sign-up option in the Sign in with Claude beta) when the connector shows a form in Claude before it connects. A region picker counts, and so does a field for a server URL or another required field.

Two other connector-related cases have the same effect. One is a person who added your server as a custom connector. The other is a connector whose button reads **Reconnect** or **Re-authorize**, which can happen after a failed connection, for example.